A bookkeeper for a small marketing agency is reviewing software costs. The team uses one MakeBox add-on for GoHighLevel to write newsletters and may want another, so he needs to know whether each one requires its own subscription. The listing for Email Marketing for GoHighLevel in the Claude marketplace on claude.com answers this in one sentence: "One MakeBox plan covers all the tools and all MakeBox plugins for GoHighLevel." By the listing's account, then, a single MakeBox plan extends in two directions. It covers all the tools, which the listing counts as more than 700 actions for contacts, conversations, calendars, deals, workflows, invoices, social posts, AI agents and more. It also covers every MakeBox plugin for GoHighLevel, so a second such plugin falls under the same plan.